**I got `AUTHRET_OVERTIME` while authenticating with the Zoom Meeting SDK on Linux. That means my JWT is invalid, right?**

That code means something else. In the Linux reference of the partner-built Zoom plugin (anthropics/knowledge-work-plugins), `AUTHRET_OVERTIME` is described as the operation having timed out. An invalid JWT token has its own value, `AUTHRET_JWTTOKENWRONG`.

Both belong to `AuthResult`, the type returned by `GetAuthResult()` on the `IAuthService` interface to report authentication status. The reference lists four values for it. Besides the two above, `AUTHRET_SUCCESS` means that authentication was successful, and `AUTHRET_KEYORSECRETEMPTY` means that the key or secret is empty.